Zero data retention (ZDR) and customer-managed encryption keys (CMEK) are both available on Claude Models on Google Cloud (Anthropic managed), and each needs arranging before use. ZDR comes on request. CMEK starts with contacting your Anthropic account representative, who turns it on for the organization that setup created. With CMEK on, open the Claude Console and work through the key steps in order: create a Google Cloud KMS key, add it, verify it, and attach it.